**Pull request feedback: a harness that rewrites `system` every turn (Python SDK, `claude-opus-5-6`)**

The proposed change to our Claude Messages API agent loop was:

```python
system_prompt += "\nFrom now on, write all SQL as parameterized queries."
```

**Blocking: this discards the prompt cache.** The string is sent as the top-level `system` field, and any modification there, one extra sentence included, changes the cache hash. The request would miss on the system prompt and on all cached messages that follow it. After dozens of turns, that means reprocessing the whole history.

**Suggested replacement.** `claude-opus-5-6` supports mid-conversation system messages, a stable feature, so after the latest user turn do this:

```python
messages.append({
    "role": "system",
    "content": "From now on, write all SQL as parameterized queries.",
})
```

The instruction now lands at the tail of the history. Everything before it is identical to the last request, the cache entry still matches, and the appended message is the only fresh input. A policy or persona change in the middle of a session is a standard use of this feature.

**Same fix for the deadline line.** The branch also regenerates a session deadline and a freshness note inside `system`. Such context has to be authoritative but changes too often to belong in a cached prefix. Send it as an appended system message, as you would a notice about tool availability.

**Different fix for the nudge.** The reminder "request independent reads together" is added after every batch of tool results, so copies accumulate. Make it a turn-scoped system message, which renders for a single turn and costs nothing afterward. The model receives just the latest copy, and the history keeps all of its entries.